**Same call, different list shape after an upgrade**

A file list made through Python's `client.beta.files` has `{ data, has_more, first_id, last_id }` on SDK releases before 1.2.0 and `{ data, next_page }` from 1.2.0 on. The installed version makes the difference: older releases send `files-api-2025-04-14` and type results to match it, and each other Anthropic SDK has its own cutoff release. Pin the older release while your code still relies on those types. After the cutoff, the beta namespace returns the stable shapes under `Beta`-prefixed type names.